**No sandbox, no stubs: what can still be measured?**

Some teams cannot redirect their agent's tools to a scratch environment and cannot stub them either. Replaying an order-cancelling request at every Claude API effort level would then change live data, a price too high for a cost measurement. Those teams narrow the test to requests that can be repeated harmlessly and say openly that the sample was restricted. This rule, which prefers a smaller sweep to a mutated production system, is called the side-effect gate.